**Q: Since srt on Windows lets git read its settings under `.config`, is my whole `.config` folder exposed to the sandbox?**

It is not. Anthropic Sandbox Runtime's Windows profile grant (alpha), the read access sandboxed commands get to parts of your user profile, covers only `.config\git` and `.config\pip` there. The rest of `.config` is not readable, and the credential stores under `.config` and `.gradle` stay denied. Configuration for Maven, pip, NuGet, Gradle and git also comes through `.m2`, `%APPDATA%\pip`, `pip`, `%APPDATA%\NuGet` and `.gradle`. For Python, the grant adds the user site-packages in `%APPDATA%\Python` and pyenv-win's Pythons in `.pyenv`. Among the files sitting in the profile directory itself, just two are readable: `.npmrc` and `.gitconfig`.